**Why some objects in your own bucket won't open**

A developer at a language-tutoring startup wants to see why a lesson reply came out oddly. He browses the company's cloud bucket, finds objects that Anthropic wrote there, and spends an afternoon failing to parse some of them into text.

Those objects are Sealed Safety Data, part of Enterprise Frontier Safeguards (EFS), which is in beta. Sealed Safety Data holds prompts, responses and model reasoning, encrypted in Anthropic's format. Its purpose is automated safety monitoring. Owning the storage doesn't change who can open it: the customer's team can't read Sealed Safety Data, even in its own bucket.

For reading what was asked and answered, the category that fits is Transcripts, which Anthropic writes in a form the team can read. They go to the bucket chosen under the workspace's **Safety Case and Transcript storage** setting.